**Invites blocked by an allowed list of email domains (Claude API)**

An organization can restrict invites to an allowed list of email domains. Under that restriction, Anthropic's Claude API answers with HTTP status 400 if the email address's domain is missing from the list. The same happens if the list has no entries at all. In the organization Invites resource, both cases carry the error code `email_domain_not_allowed`.